**Which PHP constraints get moved out of the schema, and where do they end up?**

*I've worked with JSON Schema for years. I heard the Claude PHP SDK rewrites some keywords for structured outputs and I want the exact list.*

Five arguments of the `#[Constrained]` attribute are SDK-validated: `minimum`, `maximum`, `multipleOf`, `minLength` and `maxLength`. All five are handled alike. The SDK removes the constraint from the schema it sends to the API, appends it to the field's description, and later validates the response against it.

```php
#[Constrained(description: 'Coupon code', minLength: 6, maxLength: 12)]
public string $code;
```

For `$code`, the sent schema carries no `minLength` or `maxLength` keyword. Both limits travel in the description, and the SDK checks the returned string against them. By contrast, `description`, `format`, `const`, `itemClass` and `minItems` (0 or 1 only) are sent in the schema.